**A teammate forwarded a note saying a first-party Claude product keeps its cache through setting changes. Can I close our ticket about cache loss on the API?**

Leave it open until you've tested. Reports from first-party product surfaces about keeping the prompt cache don't transfer to Claude API customers, because the serving path differs.

Check the claim with an API-side probe: make the same change in your own API requests and see whether `cache_read_input_tokens` shows cache reads afterward. There is reason for caution where effort is involved. On the Messages API, a mid-conversation change of the top-level effort can invalidate all or part of the cache, and a raw-API probe on a current top-tier model re-billed the full prefix on 3 of 3 such switches.